Before turning on a feature for a particular Claude model, a program can check whether that model supports it. The information is in a `capabilities` object, which is returned next to `max_input_tokens` and `max_tokens` for each available model. The API that supplies these values on Claude Platform is the Models API.